Get External Key in the Claude API can be called with curl against `api.anthropic.com`. The command puts the config's ID in the path through `$EXTERNAL_KEY_ID`, sets `anthropic-version` to `2026-10-21`, and passes the API key as a bearer token in the `Authorization` header. It returns the matching CMEK external key config from the caller's organization.

```bash
curl https://api.anthropic.com/v1/organizations/external_keys/$EXTERNAL_KEY_ID \
    -H 'anthropic-version: 2026-10-21' \
    -H "Authorization: Bearer $ANTHROPIC_API_KEY"
```